**We run two Anthropic organizations. If I pick the wrong one in the Verification Portal while applying as an EFS platform on Amazon Bedrock, can I just undo it?**

Not by yourself. Once the Verification Portal links an AWS account to an Anthropic organization, you have no self-service way to unlink it, so decide beforehand. The right organization is the one that will hold your user profiles, the records that identify each end customer to Anthropic. Sign in to that organization first. Next, link the AWS account and submit your application to be an Enterprise Frontier Safeguards (EFS) platform. The final portal step is accepting the EFS terms for customer use.